**My Claude Managed Agents agent works through incoming issues and opens a PR for each one. It's a stream of requests, so outcomes are out, right?**

Not in this case. Agents that answer a stream of questions normally use plain `user.message`, but what counts is what each request turns into. A request that becomes its own deliverable, like a PR per issue, still gets an outcome in its session: send `user.define_outcome` with a description and a rubric, and a grader scores the work while the agent revises. A reply or a short answer gets no outcome. So an issue that ends in a PR has one, and a question that ends in a few sentences doesn't. Managed Agents sessions are in beta.